**What changed in the reply to an MCP sampling request**

A sampling reply in the Model Context Protocol (MCP) once held exactly one text, image or audio block, a general `Role`, and an open-string stop reason for which the spec offered only `endTurn` as an example. SEP-1577 (created 2025-09-30; Final, retained as a historical record) tightened and extended it. The stop reason became `"endTurn" | "stopSequence" | "toolUse" | "maxToken" | string`, the role became `"assistant"`, and the content became `AssistantMessageContent | AssistantMessageContent[]`. The type holding these `stopReason`, `role` and `content` fields is `CreateMessageResult`. Its earlier fields were:

```typescript
content: TextContent | ImageContent | AudioContent;
role: Role;
stopReason?: string;
```